**`include_inherited` and its spelling in each SDK**

`include_inherited` is a Claude Tag API parameter. With the value `true`, reading a Slack channel returns the settings that apply there, combined from the channel, its workspace and the organization-wide Slack defaults. The name follows each language's style:

- Python: `include_inherited`
- Java and PHP: `includeInherited`
- C# and Go: `IncludeInherited`

The Claude Tag API is a beta feature that only Claude Enterprise organizations can use.